In a bookshop's order assistant, the lookup function returns the string "ERROR: no such order" as though it were a normal result. The developer wants a failed lookup to reach Claude as an error.

The Anthropic Python SDK has an exception for this: a tool reports an error back to the model by raising `ToolError`, imported from `anthropic.lib.tools`. The tool itself is a Python function decorated with `@beta_tool`, which builds the tool's JSON schema from the arguments and docstring. Here `find_order` is the shop's own code.

```py
from anthropic import beta_tool
from anthropic.lib.tools import ToolError

@beta_tool
def get_order(order_id: str) -> str:
    """Look up an order by its ID."""
    order = find_order(order_id)
    if order is None:
        raise ToolError(f"No such order: {order_id}")
    return str(order)
```

`ToolError` also accepts content blocks, such as images, and it is not logged, since it represents an intentional error response. With the async client, the decorator is `@beta_async_tool` on an `async def` function.